**Are `/Notes.md` and `/notes.md` the same memory?**

*I assumed paths in a Claude API memory store ignore capitalization, the way my laptop's file system does. Am I wrong?*

That assumption doesn't hold here. Paths in the Claude API's beta memory stores are case-sensitive, so `/Notes.md` and `/notes.md` are two different paths. If your code builds paths from varied input, settle on one capitalization so that it always refers to the path you intend.

Two other properties matter when you plan a layout. Paths are hierarchical and always start with `/`, which lets you organize memories like `/projects/foo/notes.md`. They are also unique within a store, so two memories in the same store can't share one path.